**Two prototypes at a veterinary software company**

Two engineers at a company making clinic scheduling software each built a Claude agent. One wrote her own loop that sends requests, runs tools and resends the conversation. The other used the Claude Agent SDK. Their lead wants both agents on one footing, with less loop code to maintain.

Claude Managed Agents, which is in beta (header `managed-agents-2026-04-01`), replaces a hand-written agent loop with managed infrastructure, and both starting points have a migration path. The custom loop built on the Messages API loses most of its loop code. For the Agent SDK project, most of the work is mapping SDK configuration objects to their API-side equivalents, because the SDK runs in a process the team operates, whereas Managed Agents runs in Anthropic's infrastructure. On Amazon Bedrock, parts of the standard migration guidance don't apply as written.